A QA tester receives a new build of a custom Zoom video app an hour before a review meeting. She cannot run the full test plan and needs a short list of checks that show whether the basics work.

The Zoom plugin's Video SDK runbook, found in Anthropic's `knowledge-work-plugins` repository, offers four quick probes for a Zoom Video SDK app:

- The signature endpoint, the route that issues the token, returns a valid JWT payload.
- Join succeeds for two users on the same `topic`.
- The audio/video start calls return success.
- Browser logs show no mixed-content or CORS blocking.

Between them, the probes touch the token, the join, the media start and the browser. The tester needs a second user for the join probe, and she needs the browser logs open for the last one. The runbook intends these checks to come before deep debugging.